"What do I need lined up before the change window?" asks an infrastructure engineer at a shipbuilder, whose parts-lookup MCP server signs users in with a private identity provider. The task is OAuth sign-in through an MCP tunnel in Claude Enterprise, and it has three prerequisites.

First, the tunnel must already be running, set up with either Helm or Docker Compose. The engineer must be able to edit its configuration, and it must have a route to the MCP server.

Second, someone with the Owner or Primary Owner role has to be available, because that person adds the MCP server's connector.

Third, the engineer needs the metadata of the authorization server, meaning the identity provider. It is usually found at `/.well-known/oauth-authorization-server` or `/.well-known/openid-configuration`, though those are the usual locations and a given server can differ.